**Finding git-ignored slash commands, subagents and output styles in Claude Code**

A custom slash command, subagent or output style kept in a git-ignored location ceased to be excluded from Claude Code's discovery for that reason on October 27, 2025. The behavior changed in version 2.0.28 and applied to those three types of customization. The file whose rules discovery stopped honoring was .gitignore.